Whether a Claude support chatbot understood the customer and whether its reply addressed the customer's issue are scored separately. For understanding, reviewers sample conversations and check Claude's grasp of what the customer wants, which next steps are critical, and what resolving the matter would look like. At least 95 percent is the aim, and the metric is called query comprehension accuracy. For fit of the answer, each response in a set of conversations gets a rating, with an LLM acting as grader to cover volume. A score of at least 90 percent is the aim for this second metric, response relevance.